Fetching a Zoom recording file takes two things at once: a Bearer token on the request and a client that follows redirects every time. With curl, both fit in one command:

```bash
curl -L -H "Authorization: Bearer ACCESS_TOKEN" "https://zoom.us/rec/download/..."
```

According to the Zoom plugin's `build-zoom-rest-api-app` skill in anthropics/knowledge-work-plugins, both are needed because authentication is mandatory, and redirection is possible, for the link held in a recording's `download_url`.